**If a run in my plugin eval has a non-null `error`, does that mean it automatically scored zero?**

Not necessarily. In the JSON result from Claude Code's `claude plugin eval`, `cases[].arms.with[].error` describes each with-plugin run. It is either `null` or the reason the run ended abnormally, for instance `timed out after 300s`. Some runs with an error are still graded on whatever they produced. The exception is a run that ended on an API error, which gets a score of 0 with no grading at all.

The reverse shortcut fails as well: a run stopped by a mock scores 0 while `error` stays `null`, and it is flagged by the `aborted` field instead.